**Do older Claude models get tested for speed?**

Only in two cases: the project already runs an older model, or the user requests one. Otherwise candidates come from the current generation, limited to what the account can call, and include models above the present choice as well as below it. Every candidate is paired with all of its accepted effort levels and with whichever thinking settings it takes among on, off and up-front thinking off, while nothing else moves from the current setup. The resulting combinations are the configurations of a model x effort x thinking sweep on the Claude API.